Lena runs Claude Code inside a container and wants its diagnostic output on a mounted volume so it survives the run. She pointed a variable at her chosen location, launched `claude`, and found no file there afterward.

The variable `CLAUDE_CODE_DEBUG_LOGS_DIR` only overrides the debug log file path, which otherwise is `~/.claude/debug/<session-id>.txt`. It does not switch debug mode on. That takes a separate step: the `--debug` flag, the `/debug` command, or the `DEBUG` environment variable.

```bash
export CLAUDE_CODE_DEBUG_LOGS_DIR="/mnt/logs/claude-debug.txt"
claude --debug
```

Lena could also skip the pairing and use the `--debug-file` flag, which enables debug mode and sets the path in one step.